**Nothing left to report, but the call is still open**

Sometimes the last lines from a job go out in a result marked `"status": "running"`, and the job then exits with no further output. The async tool call still needs closing on the Claude API. One short sentence such as `Job 12 has finished.` is the right `content` for that final result. Omitting `content` from a `completed` result is valid, though it risks Claude calling `wait` for output that does not exist.